The `catalog` skill in the incident.io plugin for Claude covers an organisation's catalog in incident.io. That includes the catalog's types and entries, which may be services, teams, components, customers, users and whatever else the catalog models. The skill also covers the attributes of those types and entries and the references between them.